Access Transparency has several triggers in the organization that carries Enterprise Frontier Safeguards (EFS) customer traffic. This Compliance API record of Anthropic personnel's data access turns on permanently for a new or existing workspace when you:

- turn on EFS
- turn off Anthropic Human Review
- attach a bucket or a customer-managed key, either of which Anthropic can refuse while Human Review is on

Registering a bucket alone isn't a trigger. These rules apply on Claude Platform, Claude Platform on AWS, and Claude Models on Google Cloud (Anthropic managed).